Halfway through a long job in a marathon-results analyzer, Claude's code can no longer find the cleaned split-times file that it saved minutes before. The failure always follows an interruption that the app resumed by resending the messages and tools.

The missing piece is the container. On the Claude API, responses that use the code execution tool include a `container`, which is where files from the turn live. When such a response ends with `stop_reason: "pause_turn"`, meaning the API paused its server-side tool loop, the continuation request should send that container's ID back. Without the ID, the request runs in a new container, and files from earlier in the turn are lost.

The analyzer therefore checks each paused response for `container` and, when present, includes its ID along with the unchanged paused content and the same tools.